# Code review: adopting the Postgres `SessionStore` from the Claude Agent SDK (TypeScript)

The pull request copies the reference Postgres adapter, a `SessionStore` that keeps Claude Agent SDK transcripts in Postgres through `pg`, and renames it `MyStore`. The adapter is reference code, so these items need attention before production.

**1. The conformance factory reuses one instance.**

```typescript
const store = new MyStore(/* shared table */)

describe('MyStore', () => {
  runSessionStoreConformance(async () => store, { test })
})
```

`runSessionStoreConformance`, imported from the vendored `./conformance.ts`, requires a factory that returns a fresh, isolated store on each call. Construct it inside the factory, with a unique table name:

```typescript
describe('MyStore', () => {
  runSessionStoreConformance(async () => new MyStore(/* fresh isolated state */), { test })
})
```

Omitting `foldSessionSummary` is fine, since only a store that implements `listSessionSummaries` needs it. If that method is added later, import the function from `@anthropic-ai/claude-agent-sdk` and pass it beside `test`.

**2. A helper compares serialized entries.**

```typescript
const same = JSON.stringify(written) === JSON.stringify(loaded)
```

Postgres `jsonb` reorders object keys. The SDK tolerates this because it never byte-compares entries, and our code should not do so either.

**3. The description says the store shares the request handlers' pool.** Those handlers hold connections. Give the store its own `pg.Pool`, sized for expected concurrent sessions.

**4. No cleanup is scheduled.** The table grows unbounded. Add a retention job (`DELETE WHERE created_at < ...`).

**5. Write failures are not monitored.** When `append()` fails, the failure is logged and appears as a stream error message while the conversation carries on. Alert on these errors, or gaps in the mirrored transcript will stay silent.